`aws:amz:<region>:<service>` is the format of the `--aws-sigv4` value that signs a cURL request to Claude Platform on AWS with AWS SigV4. The service part is `aws-external-anthropic`, and the region part must equal the region in the endpoint URL. For an endpoint in `us-east-2`:

```bash
--aws-sigv4 "aws:amz:us-east-2:aws-external-anthropic"
```

If either part is wrong, the response is a generic signature-rejection error that doesn't identify the cause.